The shift supervisor at a machine shop is logged in on a colleague's account while finishing plant setup. He wonders whose name will end up on the approval, and whether he is about to be shown a wall of configuration code.

Three rules in the `onboarding` skill of the Claude for Manufacturing plugin answer him, all per the plugin's `shared/replies.md` file. First, the skill tells Claude to ask for the name on an approval and never to take it from the account, so the login he borrowed doesn't decide whose name is recorded. Second, a record handed to another skill is saved and summarised, never pasted into the reply as raw YAML. Third, memory blocks, such as the `## Plant context` block that holds the plant's configuration, are written where the plant's memory lives.